**Q: When a participant withdraws, I'd expect their data to be dropped and a new person enrolled in their place. Does the anthropics/healthcare clinical-trial-protocol skill follow that approach?**

It does neither by default. For protocol Section 7.2, Anthropic's skill specifies that all data collected before withdrawal are included in analyses and that withdrawn participants remain in the intent-to-treat (ITT) population. Withdrawn participants are not replaced unless the protocol specifies otherwise. The specific reason for withdrawal is recorded in the eCRF (electronic case report form), and safety assessments are performed if possible, with the participant encouraged to complete a safety follow-up visit. Where consent has been withdrawn, the protocol should clarify, per the informed consent, whether previously collected data may be used.